**Q: Users paste meeting transcripts of wildly different lengths into my app, and I'd love to warn them before a Claude call fails. Do I need to guess from character counts?**

You don't have to guess. Claude Platform has a token counting API, which you can call before sending messages to Claude to get an estimate of how many tokens they will use. Compare that estimate with the context window of your model, which is up to 1M tokens depending on the model, and warn the user when the transcript won't fit.

This check matters because input that exceeds the context window by itself gets a 400 `invalid_request_error` ("prompt is too long") on every model. Remember that the result is an estimate, and that the window must also hold Claude's response.